Sitting at a terminal with no project set up, systems administrator Lucas wants to read one version of a Claude artifact right now. He has the version's ID and a key, and he would rather not write a program for a single lookup.

One curl command does it, using the Download artifact content endpoint of the Claude API's Compliance API, which downloads an artifact version's content for compliance purposes. With his Compliance API key in the environment variable `ANTHROPIC_COMPLIANCE_API_KEY`, he stores the ID and makes the GET request:

```bash
ARTIFACT_VERSION_ID=claude_artifact_version_abc123

curl https://api.anthropic.com/v1/compliance/apps/artifacts/$ARTIFACT_VERSION_ID/content \
    -H 'anthropic-version: 2026-10-21' \
    -H "Authorization: Bearer $ANTHROPIC_COMPLIANCE_API_KEY"
```

The value `claude_artifact_version_abc123` is a sample, so Lucas substitutes his real ID. The double quotes around the `Authorization` header let the shell expand the key variable. The response is the full text content of that artifact version.